**Q: There's a line in my Claude Code footer about being on a different model, and it won't go away. How do I clear it?**

Pick a model with the `/model` command. Claude Code 2.1.332 (November 25, 2026) added this footer line for a specific situation: a flagged message has put your session on a different model. The line is designed to stay visible while that is the case, which is why it doesn't fade by itself. It remains until you choose a model:

```
/model
```